A podcast editing tool shuts down mid-transcription. The saved history might end with a partial transcript that Claude never answered, or with Claude waiting. The developer's shutdown handler has to leave either history in good shape.

The transcription is an async tool call on the Claude API, and the handler ends it by putting a `failed` result into `messages`. Placement depends on what came last.

If no Claude response follows the call's last result, replace that result and don't add a second one. When the replaced block is a progress update (a late `running` result carrying output), copy its output into the `failed` result, or the partial transcript is lost.

If the last response contains a `tool_use` block without a result, answer it in the same message as the `failed` result. A held wait call, where Claude called `wait` and has no answer yet, gets `A result arrived.`